A fresh-query test is the more rigorous final check on an optimized Agent Skill description. The author writes 5-10 new queries, mixing should-trigger prompts (where the skill ought to load) with should-not-trigger prompts (where it ought to stay unused), and runs them through the trigger eval script. That script sends each query to the agent several times and reports a trigger rate, the fraction of runs in which the skill was invoked. This test goes further than trying a few prompts by hand.